An escape-room design assistant on Claude Opus 5.6 has five turns of history, each with a thinking block. The developer wants to send fewer of them and removes the third, which looks least useful. The Claude API answers with a 400 error.

The thinking sent back must be an unbroken run. The prefix check doesn't compare thinking blocks as content, but each block sent, apart from the first, must have the same previous thinking block as when Claude produced it. Block 4 originally followed block 3 and now follows block 2, so it fails.

With blocks numbered 1 to 5 and everything else unchanged:

* 3, 4, 5 passes, with the oldest left out.
* 1, 2, 3 passes, with the newest left out.
* Sending none passes.
* 1, 2, 4, 5 fails.

On Claude Opus 5.6 that failure is a 400 error when `prefix_mismatch_behavior` is unset.